**`COOKBOOK_MODEL` and model support for latency incentives**

`COOKBOOK_MODEL` is the environment variable that changes the model in the Claude Cookbook's Python recipe "Multi-agent teams under latency pressure and budgets", and it defaults to `claude-fable-5-1`. The recipe, published September 18, 2026, described latency incentives (a time-matters sentence, or a time budget shown on a clock line) as a newly emerging way to steer Claude. It had not been fully tested on Claude Opus 5 and earlier models, so the effect may vary after a switch.

```python
MODEL = os.environ.get("COOKBOOK_MODEL", "claude-fable-5-1")
```